Work done after a seat's usage limit has been reached is charged at standard API pricing rates on Claude Team and seat-based Enterprise plans, with price and plans subject to change at Anthropic's discretion. A member simply uses Claude or Claude Code normally, hits the limit, and chooses to keep going, at which point the extra consumption is tracked and billed. This path is open only once an Owner or Primary Owner has enabled usage credits for the organization.